**Q: All my bubbles look identical. Can a Claude Code mod alternate between a few looks for messages in the Desktop app's Code tab?**

It can vary them, though not in a fixed alternation. In the `style` object passed to `$.theme.set`, set `UserMessage` (your messages) or `AssistantMessage` (blocks of text in Claude's replies) to a list of up to four objects instead of one:

```javascript
const style = {
  AssistantMessage: [
    { backgroundColor: '#e9e9ec', color: '#1c1c1f', padding: 12 },
    { backgroundColor: '#dbe8ff', color: '#1c1c1f', padding: 12 },
  ],
}
```

Each message gets one of the objects, in no set order, and keeps it. The list order therefore doesn't decide which message gets which look. Message styles need Claude Code v2.1.329 or later in the Code tab.